**Finding out whether an SSH host qualifies for resume**

To learn why Claude Desktop won't resume conversations on a Linux or macOS SSH host, read one word in the device's log. A qualifying host gets `bound` as that word. It ends the most recent line containing `[SSH] Whether conversations on <host> may be resumed here:`, or, on versions earlier than 18.19841.0, `[SSH] Whether Claude Code on <host> goes to Amazon Bedrock and is held to it:`. The file is `main.log` in the logs directory of the device, not the host.